**Accepted without reasoning, or rejected: results of forcing a Claude tool call**

Requiring a tool call in a Claude API request that uses adaptive thinking leads to one of two results, depending on the model. Where forced tool use is supported, the request succeeds, the call is the first thing in the response, and no thinking block is present. Where the model lacks that support, the forcing is rejected, and this happens on every request. Both results come from the same configuration: `tool_choice` set to `any` or `tool`.